A helpdesk tool at a property-management firm gets the same question often: who decided that leaving directory sync off was fine? The developer has been searching old chat threads for the answer.

Security posture results from the Claude Compliance API can identify that person. In an example response to a Compliance Access Key holding `read:compliance_org_data` and `read:compliance_user_data`, each non-null `attestation` (a sign-off on a control) includes an `attested_by` object beside `state`, `attested_at`, and `comment`:

```json
"attestation": {
  "state": "in_force",
  "attested_at": "2026-10-20T15:04:00.220114Z",
  "comment": null,
  "attested_by": {
    "type": "user_actor",
    "user_id": "user_01WxYzAbCdEfGhJkMnPqRsTu"
  }
}
```

The tool reads `attested_by.user_id`. It must also accept a `null` `attested_by`, which occurs when the key holds neither `read:compliance_user_data` nor `read:org_audit`, when the person's account is deleted or being deleted, or when the endpoint does not return who attested for the organization.